**Q: New to this. Do I have to create and save every helper agent up front before my Claude Managed Agents agent can hand work to one?**

Not with the default settings of `multiagent_20261001`, a type of the `multiagent` parameter in the beta Create Agent endpoint (POST `/v1/agents`, header value `managed-agents-2026-04-01`). Enabled `subagents` let the agent spawn session threads, and a thread runs one of two kinds of agent. A predefined agent is a saved one listed in `predefined_agents`. An inline agent is defined by the agent at the moment it spawns the thread and isn't saved.

```json
"subagents": {
  "type": "enabled",
  "predefined_agents": ["<agent ID>"]
}
```

Disabling `inline_agents` makes at least one predefined agent mandatory.